Halfway through a session, an open-source contributor named Mateo has Claude add his new fork as a git remote. He expects it to be treated like the remote that was already configured when he opened the project.

In Claude Code's auto mode, a classifier model reviews actions instead of the user, and it starts with a narrow idea of what is trusted: the working directory and the remotes that were configured for it when the session started. A remote added during the session with `git remote add` isn't trusted. Changing an existing remote's address with `git remote set-url` during the session doesn't get around this, since a repointed remote isn't trusted either. Everything else is treated as external until Mateo configures trusted infrastructure.